Sessions run on Amazon Bedrock, on Google Cloud's Vertex AI, or on Microsoft Foundry fell outside the scope of a beta that Anthropic announced on August 11, 2026. Two ways of using Claude Code were excluded as well: Claude Code on the web, and access through the Claude Platform. These were the limits of the beta that extended Claude's Compliance API to Claude Cowork and Claude Code.